**Q: What gets flagged for review in Brand Voice's discover-brand triage?**

Three kinds of material are flagged by the discover-brand skill in Tribe AI's Brand Voice plugin for Claude Cowork. The first is sources with conflicting information. The second is STALE sources that teams may still be referencing, where STALE is the category for outdated content superseded by newer versions. The third is sources with high specificity but low authority, meaning that the guidance is detailed and actionable but its author ranks low on organizational authority, such as an individual contributor or an unknown author. Flagging for review is one of three triage outcomes, alongside inclusion in deep fetch and exclusion.